A document drafting product passes long text as arguments to a custom save tool, and the developer wants those arguments streamed at a finer grain than standard buffering gives. The Claude API controls this per tool with `eager_input_streaming`. Setting it to `true` enables fine-grained input streaming for that tool, while `false` keeps standard buffered streaming. The save tool's definition gets:

```json
"eager_input_streaming": true
```

Because the property sits on each tool definition, the product's other custom tools can stay buffered with `false`.

Only user-defined tools accept `eager_input_streaming`. It is unavailable on Anthropic-provided tools, whether server tools like web search or client tools like the text editor tool (`text_editor_20250728`). Had the developer used the text editor tool for saving drafts, this property wouldn't be an option.